After packaging its level-design style rules and a validation script for Claude, an indie game studio tried to refer to the package by a friendly name, "level-checker". The programmer also wondered who else would see it.

The package is a custom Agent Skill. Custom Skills are uploaded and managed through the Skills API, and they are private to the developer's workspace. They are addressed by a generated skill ID that looks like `skill_01AbCdEfGhIjKlMnOpQrStUv`. Short names such as `pdf` belong to Anthropic's pre-built Skills.

In a Messages API request, the studio sets `type` to `custom` and supplies the generated ID. In Python:

```python
container={
    "skills": [
        {
            "type": "custom",
            "skill_id": "skill_01AbCdEfGhIjKlMnOpQrStUv",
            "version": "latest",
        }
    ]
}
```

As with any Skill, the request must include the code execution tool in its `tools` array.